**My loop exits on end_turn and the test results never reach Claude**

*I've written plenty of tool loops that stop when `stop_reason` is `end_turn`. After moving to async tools on the Claude Messages API, I expected Claude to always call `wait` for a running call. Why are results going missing?*

Claude has two ways to wait for an async result. It can call the `wait` tool that you declared in `tools`, or it can end its turn with no tool call. Your loop covers only the first.

An `end_turn` response while a call's latest result is `"running"` doesn't mean the work is done. Keep the loop alive, wait until a running call has a result, and send it in a new `user` message. Set your own time limit on that wait.